For agents to read and check a codebase and ticket systems, the first repository should be one where Claude can more easily work with full context. A corrected, merged repo map and a short CLAUDE.md shared by the team are example features of such a repo. Tracking every session in it lets the team build evals (test cases defining correct results) for iterating downstream, and Claude should have connections to the coding team's internal tools or third-party plugins. Anthropic gave this guidance on December 17, 2026 in "The path to an AI-native SDLC".